**Hook callback signature (Python Agent SDK)**

A hook callback in the Python Agent SDK can be an async function taking three arguments: `input_data` (a dict describing the event), `tool_use_id` (a string or `None`) and `context` (a `HookContext`). It returns a dict. For tool events, `input_data` carries values such as `"tool_name"` and `"tool_input"`. An empty dict is the return value when the hook makes no decision.

```python
from typing import Any
from claude_agent_sdk import HookContext

async def my_hook(
    input_data: dict[str, Any], tool_use_id: str | None, context: HookContext
) -> dict[str, Any]:
    print(input_data["tool_name"], input_data["tool_input"])
    return {}
```